**A name and `reference_id` are not always enough**

Creating a user profile for a customer normally takes a name and your own `reference_id`. One group of developers on Claude Platform's Linked billing beta needs more: organizations that Anthropic has limited to billing customers. For them, a profile made with only those two values can't be billed. New profiles get the extra field at creation, and older profiles are fixed with an update. The field and value are `"access_type": "passthrough"`.